**Other incident documents a team can standardize with Claude Cowork**

Besides the review sent to customers, an incident may call for an internal retrospective, an update to the status page or a summary of service-level agreement (SLA) credits. A team can have Claude Cowork handle any of the three and turn each one into a skill, so everyone runs it identically. The method is the one used for the support incident postmortem, the Cowork use case that drafts customer-facing incident reviews.